**A brand-new Ruby project with traced Claude calls**

Starting from scratch, a Ruby project has neither the Anthropic SDK nor the OpenTelemetry SDK, so printing spans for Claude requests takes two additions:

```bash
bundle add anthropic
bundle add opentelemetry-sdk
```

Had the project's `Gemfile` already contained `anthropic`, the first line would be replaced, because the gem then only has to be brought up to date with `bundle update anthropic`.